An operations director at a growing company can no longer follow everything happening across its teams, and she asks whether anyone in a similar role has found an AI agent useful for more than saving minutes. Curtis Salinas, Head of Business Technology at Harvey, spoke to this in Anthropic's December 10, 2026 announcement of Claude Duet, its proactive agent for work. He called Claude Duet "the closest thing I've had to a chief of staff who never clocks out." He described what it does for him: "It reads everything, flags what needs me, and does the prep before I ask." On the director's question, he said: "The time savings are nice, but the real change is coverage." Salinas explained that he could follow far more of the business than one person could and still know what was moving.